Hosts who buy scripts from a murder-mystery party generator are charged one credit per finished script. The billing code deducts a credit whenever the response shows that a backup model was used, and some hosts have paid for nothing.

The generator uses server-side fallback, a Claude Messages API beta (`server-side-fallback-2026-07-01`) that reruns a refused request on another model. Its check looks for a `fallback_message` entry in `usage.iterations`, the response's list of attempts. That entry proves only that a fallback model ran. The fallback model can decline as well, and in that case the app gets the last refusal.

The missing test is `stop_reason`. With a `fallback_message` entry present, the fallback model answered when `stop_reason` is anything other than `refusal`, such as `end_turn`. When it is `refusal`, the host's request went unanswered and no credit should be deducted.